`AnthropicOkHttpClient.builder()` in the Anthropic Java SDK v3 (Claude API version `2026-10-21`) can produce a client that carries both a gateway token and an API key, provided both are written as raw headers. Calling `.apiKey()` and `.authToken()` together is not the way, since `build()` then throws.

```java
AnthropicClient client = AnthropicOkHttpClient.builder()
    .putHeader("Authorization", "Bearer " + gatewayToken)
    .putHeader("X-Api-Key", apiKey)
    .build();
```

The gateway consumes the token and must remove `Authorization` before the request reaches the Claude API, which expects one credential per request.